**Q: How should the user message look when I return tool output to Claude? My template appends a short note for context every time.**

Drop the note. In the Claude Messages API, the user message should contain only the `tool_result` block:

```python
# Correct
{"role": "user", "content": [
    {"type": "tool_result", "tool_use_id": "toolu_123", "content": "6912"}
]}

# Incorrect
{"role": "user", "content": [
    {"type": "tool_result", "tool_use_id": "toolu_123", "content": "6912"},
    {"type": "text", "text": "Here's the result"},
]}
```

Never add a text block immediately after a tool result. Doing so establishes a pattern in which user input follows every tool use, and Claude follows that pattern by ending its turn. The symptom is an empty response, 2–3 tokens with no content, whose `stop_reason` is `end_turn`. Sending the result by itself is how you prevent it.